**Which integrations are worth connecting for an ad recap in Cowork? Do I need a data warehouse?**

A warehouse isn't required. Three connectors are suggested for an ad performance recap in Claude Cowork, and the warehouse one is optional:

- **HubSpot** pulls campaign performance and attribution, which lets the recap tie spend to pipeline.
- **Google Drive** is also on the suggested list.
- **BigQuery** (optional) queries ad-platform and GA4 data from your warehouse, so you don't have to pull exports.

Without BigQuery, you put the platform exports in a folder on your machine and point Cowork at it. All three connectors are set up under Customize → Connectors, and you control their permissions and access.